Marcus, a freelance developer, opens a client's project notes and finds only a vague line telling readers to install things and start the server. Neither he nor Claude Code can run that sentence in a terminal.

The claude-md-improver skill, from the CLAUDE.md Management plugin in Anthropic's claude-plugins-official repository, has a tip for this called "Actionable commands". It advises that all commands documented in CLAUDE.md, the file that gives Claude Code its project context, should be copy-paste ready. The skill's own sample update shows the form, adding exact commands under a Quick Start heading:

```bash
npm install
npm run dev  # Start development server on port 3000
```

Marcus would replace the vague line with his project's real commands written out the same way. In an audit, the skill weighs actionability as High and checks whether instructions are executable and not vague.